By default, the Anthropic Terraform provider (public beta) fetches every item when it reads an organization's rate-limit entries. To put a ceiling on how many are fetched, give a number to the optional `max_items` argument of the `anthropic_rate_limits` data source. A value of 0 does not mean "fetch nothing": like omitting the argument, it fetches all items.

```hcl
data "anthropic_rate_limits" "everything" {
  max_items = 0
}
```